An HVAC contractor named Fatima is opening a second office in another town. She wants to learn which public bodies are close to the new address and what agreements and orders they already have in place.

Civic IQ, a Claude marketplace listing for companies selling to US state and local government, can search both. Its data covers government agencies near a location, as well as public contracts and purchase orders. It can also search signals from a user's saved Civic IQ digest workspaces. In Civic IQ, pre-RFP signals are projects that agencies discuss in public council and board meetings.

Fatima would give the location in a plain-language request inside Claude, then ask about contracts and purchase orders for the agencies that come back. She needs a Civic IQ account on a paid plan, because contracts, nearby agencies and digest workspaces are all part of paid plans.